Setting `user_profile_id` on a call in the Anthropic Python SDK causes the SDK to attach the `anthropic-user-profile-id` header, attributing the Claude API request to that end customer's user profile.

```python
import anthropic

client = anthropic.Anthropic()

message = client.messages.create(
    model="claude-opus-5-6",
    max_tokens=1024,
    messages=[{"role": "user", "content": "Hello, Claude"}],
    user_profile_id=profile_id,
)
```

Here `profile_id` is the `uprof_` ID from your own record of the signed-in end customer. Assign it in one shared place, for instance a gateway or an API client wrapper.